The query string `?audience=https://api.anthropic.com&format=full` shapes the identity token that the Google Cloud metadata server issues for Claude API Workload Identity Federation. Its first parameter, `audience`, takes the value you intend to register on the Anthropic side, here `https://api.anthropic.com`. Its second, `format=full`, makes the response carry the `email` claim, the service account's readable address. An Anthropic federation rule should match on that `email` claim together with `sub`.

```text
GET http://metadata.google.internal/computeMetadata/v1/instance/service-accounts/default/identity?audience=https://api.anthropic.com&format=full
Metadata-Flavor: Google
```